**Recognizing a session end caused by a resume**

A hook written for the Claude Agent SDK for TypeScript may need to treat a session that ended because of a resume differently from one that ended for another reason. Release 0.2.79 made that distinction possible by giving resume-triggered endings their own exit reason. The value is `'resume'`, a member of the `ExitReason` type.